A chief information security officer has heard about Anthropic's strongest model for cyber work and wants its results on her company's code. Her company is an Enterprise customer but has no direct access to that model, and she wonders whether that rules her out.

It does not. Claude Security, Anthropic's product for scanning code and suggesting patches, now runs its scans on Claude Mythos 5.1 for all Enterprise customers. Anthropic describes Claude Mythos 5.1 as "our most cyber-capable model."

In Anthropic's words, customers "get Mythos-quality vulnerability findings without needing direct access to the model." What her team receives is the output of the scan, the vulnerability findings, and the way to get them is to run scans in the Claude Security app on Claude.ai, the only place where scans powered by Claude Mythos 5.1 are available.